# Questions and answers about dictation in Claude for M365

**What does dictation do, and where does it work?**

It replaces typing with speech when you write a prompt. The feature is part of Claude for Excel, Claude for PowerPoint, Claude for Word, and Claude for Outlook, which together make up Claude for M365. It is limited to the desktop versions of these applications and to organizations that use direct Claude authentication.

**Does a recording of my voice stay around after I dictate?**

No. The add-in streams your audio to Anthropic to be transcribed, and the audio is not retained once transcription is finished. The text in your composer, the field where the prompt is written, is the only thing that remains.

**My company connects Claude for M365 through Amazon Bedrock. Why don't we get dictation?**

Amazon Bedrock is a third-party platform, as are Google Cloud Vertex AI, Microsoft Foundry, and LLM gateways. In such an environment, Claude for M365 does not send your prompts directly to Anthropic. Since what you say aloud is effectively a prompt, dictation is not offered under third-party authentication.

**Can people on a third-party platform still speak instead of type?**

Yes, though not with Claude's own dictation. They can use the dictation built into their operating system or the dictation feature of their Office application.

**Would opening the desktop application fix that?**

Not for a third-party connection. The desktop application is required, but direct Claude authentication is a separate requirement, and both have to be met.